Amara is writing a Python dispatcher for a logistics dashboard. She has offered Claude several functions through the Claude API's `tools` parameter, and when Claude asks for one, her code has to work out which function to run, with what arguments, and how to keep track of that particular request.

Everything she needs is in the ToolUse block, the part of Claude's assistant message that tells her code what to call. It carries four things. There is an ID for tracking the tool call. There is the name of the function to call, such as "get_current_datetime". There are the input parameters, formatted as a dictionary. And there is the type designation "tool_use".

Her dispatcher can find the block by its "tool_use" type, pick the function by name, pass it the input dictionary, and keep the ID for tracking.